**Q: I updated Claude Code, but my background sessions were started on the old binary. How do I get them onto the new one?**

Restart them with `claude respawn --all`. The `--all` flag restarts running background sessions, and picking up an updated Claude Code binary is one reason to use it. To restart a single session, pass its ID; `claude respawn <id>` works whether that background session is running or stopped:

```bash
claude respawn --all
claude respawn 7c5dcf5d
```

Note the difference in scope: `--all` restarts sessions that are running, so bring back a stopped one by naming its ID.